An engineering manager looks after Claude Code for sixty developers and wants its organization-managed configuration handled by a TypeScript script instead of by hand. Her team also runs a small service that sends screenshots to the Claude API, and oversized ones fail under a generic label.

Two consecutive releases of the Anthropic TypeScript SDK are relevant. Version 1.11.0 (2026-11-19) added Claude Code managed settings to the Admin API, which is what the configuration script should call. That release also added the `sandbox_egress_restricted` error to Admin API plugin methods, worth handling if the script touches plugins. Version 1.12.0 (2026-11-20) added the `image_dimensions_too_large` error code, which the screenshot service can recognize and report by name.

Upgrading both projects to 1.12.0 or later covers all three additions.